**Why is `pdf` showing up when I list Skills? I never created it.**

*I called List Skills on the Claude API expecting to see just our uploads.*

Nothing is wrong with your workspace. The List Skills endpoint returns Agent Skills from both sources in one listing: the pre-built ones that Anthropic maintains, `pdf` among them, and the custom ones that you uploaded. To narrow the results to one origin, use the endpoint's `source` parameter, which filters by where a Skill comes from.

Even unfiltered, the entries are recognizable by ID. Anthropic Skills have short names (`pptx`, `xlsx`, `docx`, `pdf`), and custom Skills have generated IDs such as `skill_01AbCdEfGhIjKlMnOpQrStUv`.